**Local skills missing over SSH**

*Skills in `~/.claude/skills/` on my laptop don't show up in my Claude Desktop SSH session. Bug?*

No, that's expected. Claude Desktop copies most of your Claude account's skills to the remote machine of an SSH session, but it doesn't copy the `~/.claude/skills/` folder from your computer. Since Claude Code is running on the remote machine in that session, the folder has to exist there.

Copy the folder into `~/.claude/` on the remote machine yourself. After that, start a new session in Claude Desktop to use those skills.